Endpoints, auth, and rate limits are the details that come back alongside matching APIs when a user tells Claude, in ordinary words, what project they are working on. The Claude marketplace listing that describes this workflow is Jentic, which searches over 10,000 APIs and returns those suited to the description.